**`bypassPermissions` mode at the permission mode step**

`bypassPermissions` is a Claude Agent SDK permission mode applied at the fourth step of evaluation. There, Claude Code approves each tool call that arrives, except for the actions that no mode auto-approves. Only calls that survive the earlier steps get this far. Deny rules and ask rules are evaluated beforehand, so a denied call stays denied and an ask rule still sends its call to `canUseTool`.